"If the Console lets me flip the switch, we must be ready," says an engineer on a real-estate listing writer, about to require each brokerage's own credential for billing.

The Claude Console's approval proves less than that. In Linked billing, part of Claude Platform OAuth (a Beta Service), turning off operator-only authentication stops your operator service account from billing linked customers without their OAuth access tokens. At that point the Console verifies just three things about your app: it has `billing:attribution`, it has `offline_access`, and it has a default workspace.

Two checks remain yours, and both come before the change. Confirm that your store holds a refresh token for every linked customer, and confirm that requests sent with their access tokens succeed. A brokerage whose refresh token has been lost can't be billed after the change until it links again.